A bid recommendation that reverses without comment between two readings leaves the estimator unable to trust either one. For that reason, when a customer's reply flips the outcome, Claude is told to state the change openly and give the cause. Every reply goes back through extraction with a source reference of its own, triggers a re-score, and updates the inquiry already on file instead of creating another. These rules belong to step 3 of the bid/no-bid process in `customer-inquiry-intake`, a skill in Anthropic's Claude for Manufacturing plugin.